Aisha administers her company's Claude Console account. A developer forwarded her a note saying organizations can volunteer their Claude Code sessions to help improve Claude, with a button to click under Settings > Privacy controls. She has searched that page twice and found no such button. Her company's account is on Anthropic's zero data retention agreement.

That agreement explains the missing button. The note describes the Development Partner Program, Anthropic's optional program for sharing Claude Code sessions to improve its services, including model training. Accounts on the zero data retention agreement are not eligible, and the option to join does not appear in their settings. Organizations on invoice billing also see no join option, but their case differs: they can ask their Anthropic account executive whether they are eligible.